Blank columns appeared in the monthly access spreadsheet at a genealogy research app right after the developer updated the Anthropic SDK. Her export script reads the Admin API, which manages an Anthropic organization under `/v1/organizations/*`, and every request still succeeds.

The likely cause is API version `2026-10-21`, which newer SDK and `ant` CLI releases send by default. On that version, several Admin API and Claude Enterprise responses leave out an old field, and no error says so. The script has to read the replacement field instead:

- API keys: `workspace_id` becomes `scope`, with different values.
- Rate limits: `group_type` becomes `group.type`.
- RBAC groups: `roles` becomes `role_ids`. Group members: `group_id` becomes `rbac_group_id`. RBAC roles: `name` becomes `display_name`.
- Claude Enterprise Analytics: `actor.email` becomes `actor.email_address` in per-user usage and cost reports, and `summaries` becomes `data` in activity summaries.